Writing firewall rules for a new cluster, Tomás expects a separate Anthropic hostname for model calls, another for feature flags and another for analytics. His team is deploying a Claude Code self-hosted environment, which runs cloud sessions on runners inside the company network and is in public beta on Team and Enterprise plans.

One host covers all of those. Without a self-hosted Agent Proxy, the deployment requires egress to `api.anthropic.com` on port 443 over HTTPS. That host carries the runner control plane and session streaming, model inference, feature flags, product analytics, JWKS key fetches and commit signing.

It also carries Anthropic-managed git, which routes `github.com` git traffic through Anthropic, when the runner sets `--use-anthropic-git-proxy`. Anthropic-managed git uses WSS, so if Tomás turns that flag on, his rule must permit WSS as well as HTTPS on port 443.